A senior engineer named Tomasz looks after the payment code for an online shop. He would like help restructuring a tangled module, but he refuses to let any tool change production code before he knows what it intends to do. So far he has avoided using Claude Code on that module at all.

Plan mode in Claude Code addresses this concern. Pressing **Shift+Tab** enters plan mode, in which Claude describes the changes it intends to make and presents them for approval before executing them. Tomasz can read the plan while the files are still untouched.

He presses Shift+Tab, asks Claude to split the module into smaller functions, and reviews the proposed steps before approving them. He then reads the resulting diff, the line-by-line record of changes. Plan mode combined with normal diff review means nothing is applied that he has not inspected, which is the standard he already holds pull requests to.